`client.WithOptions(options => options with { ExtraHeaders = ... })` produces a copy of an Anthropic C# SDK client. The copy sends the headers listed in `ExtraHeaders`, a dictionary of header names and values, on its Claude API requests. Nothing changes on `client`, which continues with the settings it had before the call.

```csharp
var copy = client.WithOptions(options => options with
{
    ExtraHeaders = new Dictionary<string, string> { ["anthropic-workspace-id"] = "wrkspc_other" },
});

var message = await copy.Messages.Create(new MessageCreateParams
{
    Model = "claude-opus-5-6",
    MaxTokens = 1024,
    Messages = [new UserMessageParam { Content = "Hello" }],
});
```